**Date-range rollup mode and the managed-auth fields**

Rollup mode, enabled with `starting_date`/`ending_date` on the Claude API's `GET /v1/organizations/analytics/connectors` (Claude Enterprise plan, `read:analytics` scope), computes `managed_auth_distinct_user_count` and `individual_auth_distinct_user_count` exactly over the window, as distinct users with at least one qualifying day. This requires the whole window to start on or after 2026-07-01. The null-versus-0 rule and the rule for mint events (managed credentials provisioned for a user) then apply to the window in place of the day. A range starting earlier reports every managed-auth field as null, never a partial-window value.